**`context.history_file` and `context.add_dirs` in plugin evals**

`context.history_file` and `context.add_dirs` exist only in the `case.yaml` file of a `claude plugin eval` case (Claude Code v2.1.269 or later). `context.history_file` names a `.jsonl` transcript in the case directory to resume, and the case's prompt becomes the next user turn. `context.add_dirs` lists directories inside the case directory that Claude may read during the run. They are granted read-only.

```yaml
schema_version: "1.1"
name: follow-up-question
context:
  history_file: earlier-session.jsonl
  add_dirs: [fixtures]
```